A script that captures the standard output of Anthropic's `ant` command-line tool and looks there for an API error's JSON finds none once it runs against 2.17.0, the release of 2026-12-07 that moved those errors. They are printed on stderr, so the capture has to target that stream. In this shell example, `"$@"` represents whatever arguments are passed to `ant`:

```sh
err=$(ant "$@" 2>&1 >/dev/null)
echo "$err"
```